**Is there a way to do my small-business bookkeeping from within Claude? I use Xero, and my accountant mentioned some plugin.**

The plugin your accountant mentioned may be NumbersGame, which is listed in the Claude plugin marketplace at claude.com/marketplace/plugins/numbersgame. NumbersGame brings bookkeeping for two accounting systems into Claude: QuickBooks Online and Xero. Since your books are in Xero, you are on one of the two systems that its listing names. The listing describes the plugin as "QuickBooks Online and Xero bookkeeping inside Claude," meaning that the bookkeeping work on those systems happens within Claude itself.